`unknown` is the failure kind on Claude Desktop's EDR (endpoint detection and response) install events for a result the app couldn't learn. Claude's virtual machine (VM) didn't answer in time, stopped or restarted, or gave an answer that the app doesn't accept. The script may or may not have run. Common reasons are `deadline_exceeded`, `vm_stopped` and `malformed_status`. For `malformed_status`, the `edr_malformed_check` attribute says which check the VM's answer failed. For a run that was cut off, `edr_last_observed` gives the last state Claude Desktop saw.